**MCP Server Cards and the scope of remote connectivity**

MCP Server Cards, defined by SEP-2127 (a Final, Extensions Track proposal for the Model Context Protocol created 2026-01-21), are static metadata documents that describe remote MCP connectivity and nothing else. They do not cover packages that a user installs locally. That territory belongs to the MCP Registry's `server.json`, which describes registry entries, including locally installable packages and their runtime configuration. The Registry owns the `server.json` schema, and the Server Card extension defines neither a `Server` superset nor any package-installation types.